**Is there an audit record when someone archives an MCP tunnel?**

There is. The Compliance API endpoint `GET /v1/compliance/activities` returns a `tunnel_archived` activity when an MCP (Model Context Protocol) tunnel has been archived. The record names the affected tunnel in its `tunnel_id` string field, and its `actor` field describes the actor behind the activity.

To list only archive events, filter by type:

```
GET /v1/compliance/activities?activity_types[]=tunnel_archived
```

The list is paginated, and a page can hold fewer than `limit` activities while `has_more` is still `true`. Keep paging until `has_more` is `false` so that you don't miss an archived tunnel.